A site reliability engineer wants fewer processes to look after on the host that runs his team's agent sandboxes. In production nobody grants new network access on request, so he wonders whether the service that answers such requests can go.

It can. In the Run (production) phase of the openshell-policy quickstart in anthropics/claude-quickstarts, the reviewer is optional. The reviewer is the service that decides proposals, the network rules a blocked agent asks for, and in Run it only answers "no".

Removing it has a cost. The NVIDIA OpenShell gateway is set never to approve by itself, so without the reviewer a proposal waits unanswered. With the reviewer running, the agent is told no at once, and the circuit breaker works.